A transactions attorney has his team verify every line that an AI contract-review tool extracts. He now wants a smaller sample checked, and asks what changing that preference would do in practice.

The setting is AI bulk-review trust, part of the M&A module (Luminance / Kira) in the practice profile of the corporate-legal plugin in Anthropic's claude-for-legal repository. He can change it with `/corporate-legal:customize`, and the skill gives this case as one of its examples. Moving the trust level from "check every row" to "spot-check 10%" means that `/ai-tool-handoff` will QA a 10% sample rather than every extraction. The skill has Claude show the current value, explain this downstream effect and get his confirmation before the new value is written to the config.